To see how Poptin popups and embedded forms are performing and how they rank, a Claude user can rely on a skill that works from the connected Poptin account. It comes with Pop Ups & Forms - Poptin, the plugin that Poptin lists in the Claude marketplace. The skill that handles this review is named `analyze-poptin-popups-and-forms`.